A documentation-site builder uses a Claude API agent to restructure large manuals. Whenever an attempt gets cut off mid-reply, a home-made loop submits the same job again. The logs show many jobs failing twice.

Those cut-offs come from `max_tokens`, the cap on the length of one response, and they are reported as `stop_reason: max_tokens`. Retrying capped attempts rarely helps. At the same cap, most of them fail again. At a higher cap, the team pays for the wasted first attempt as well as the second, because the discarded turn was still billed. The fix is to give the first attempt enough room: set `max_tokens` to 64,000 for agentic work, or to the maximum of 128,000 when one cut-off attempt is costly. Billing covers tokens generated, not the cap, so the unused room is not charged.